**The `effort` parameter on the Claude API**

`effort` scales how many thinking and tool-use tokens a Claude model spends on a problem, and it does so without changing which model runs. Lowering it cuts output tokens and turns while keeping capability intact. Swapping the model string is a different kind of change: it alters both the per-token price and the intelligence ceiling. For that reason, toggling `effort` on the baseline model is the lever to try first. Support varies by model, and Haiku 4.5 does not take the parameter.